**Java here. A tool event came from one of the workflow's sub-agents. Which ID goes in my reply, the thread's or the event's?**

Use the event's `id`. In Claude Managed Agents (beta), calls from a workflow run's threads (the agents working inside a background multi-agent program) arrive on the primary stream, and `session_thread_id` (`sessionThreadId` in Java) names the thread that made the call. Pass the event's `id` as `tool_use_id` for a tool confirmation or as `custom_tool_use_id` for a custom tool result. Java spells these `toolUseId` and `customToolUseId`, PHP uses `toolUseID` and `customToolUseID`, and C# and Go use `ToolUseID` and `CustomToolUseID`.

Reply as soon as the event arrives. Don't hold it for `session.status_idle`, because the session can stay `running` while the run's other threads work.